**Comparison: Claude and other models in Jumpcut's script analysis**

Jumpcut's product ScriptSense analyzes screenplays for entertainment teams through a multi-step script breakdown process. Anthropic's case study identifies Claude 3 Opus as the model Jumpcut uses. The task is demanding because a 100+ page screenplay often holds several storylines, flashbacks and shifts in point of view, tied together by dialogue, scene and action descriptions, and transitions. The case study says standard summaries from large language models (LLMs) fall short of capturing that nuance and subtext.

Two Jumpcut leaders compared Claude with the alternatives: Kartik Hosanagar, Chairman and Founder, and Dilip Rajan, Co-Founder and Head of Product. The table gives their own assessments.

| Point | Other models | Claude | Speaker |
|---|---|---|---|
| Nuance | They could not capture what made a script unique. | It analyzed scripts more effectively, and its work sounded more human. | Hosanagar |
| Prompt effort | They required significant prompt engineering. | It needed significantly less prompt work. | Hosanagar |
| Subtask performance | Tests and evaluations covered all major foundation models. | It performed best at the summarization and creative analysis subtasks of the breakdown process. | Rajan |
| Prompt engineering speed | The baseline was the other LLMs Jumpcut had previously tested. | The process was faster, and the team found Claude more responsive to detailed instructions and easier to steer. | Rajan |

Rajan said the outcome was more context-rich results that help entertainment teams make informed decisions faster. He also credited tooling: the workbench in the Anthropic Console made it easy for the team to collaborate, iterate and test the various prompts involved in breaking down a script.